The inherited `CLAUDE_CODE_CHILD_SESSION` marker notice can appear when you start an interactive Claude Code session inside another session that has saving turned off, such as a `claude -p --no-session-persistence` run:

```text
Transcript saving is off — inherited CLAUDE_CODE_CHILD_SESSION marker · restart with CLAUDE_CODE_FORCE_SESSION_PERSISTENCE=1 to keep future transcripts
```

Enter `/export` to keep a copy of the current conversation. To have your next session saved, exit and start `claude` from your shell with `CLAUDE_CODE_FORCE_SESSION_PERSISTENCE=1` set.